Two kinds of ID circulate in a Go program built on Claude Managed Agents (beta), and each belongs to its own part of the Anthropic Go SDK client. Delivering an event, such as a user message, uses `session.ID` with `Send` under `client.Beta.Sessions.Events`. Changing an agent, listing its versions or archiving it uses `agent.ID`, and those operations are `Update`, `Versions.ListAutoPaging` and `Archive` under `client.Beta.Agents`.

```go
_, err = client.Beta.Agents.Archive(ctx, agent.ID, anthropic.BetaAgentArchiveParams{})
```